**Troubleshooting: missing remote sessions and transcripts in the Compliance API**

These entries apply to Claude Enterprise organizations that use `GET /v1/compliance/apps/sessions/remote` to list session metadata and `GET /v1/compliance/apps/sessions/remote/{session_id}/messages` to fetch a single session's transcript.

**The messages endpoint returns 404 for a session that was just listed.** Check `status`. A `pending` session is still being provisioned and has no transcript, so the 404 lasts until provisioning completes. The other statuses are `active`, `paused`, `archived` and `failed`.

**A session is absent from the list.** Deleted sessions are never returned. If the session was not deleted, look at the filters. A `user_ids[]` filter (1–10 IDs, obtained from List organization users) matches the owning user only, so agent-owned sessions, including agent-owned Claude Tag sessions, drop out whenever it is set.

**Today's run of a Cowork scheduled task does not appear with today's date.** A cloud run can continue an existing session instead of starting a new one. In that case `created_at` records when the session began, and a recent `created_at` window can miss it. The session has the same owner as the task, so for a task that a user created in Cowork, filter on that user's ID and widen the window.

**A task ran, but `scheduled_task_id` is `null` or shows a different task.** The field holds the `trig_` ID of the task whose run started the session, and a continuing run does not alter it. It is `null` whenever no task is recorded, even if a task started or ran there. The list offers no `scheduled_task_id` filter, sessions carry no task name or schedule, and the referenced task might no longer exist.